**My Claude Academy completion count looks too low. I count rows with a badge date.**

*People tell me they finished a course, yet my report skips them.*

The badge is the wrong signal. Some Claude Academy courses have no badge, and a badge can be deleted or revoked, so `badge_issued_at` can't tell you who finished. Each enrollment that the Admin API returns (one member's record in one course) has a `status`, and the member completed the course when `status.type` is `completed`. With the Python SDK:

```python
enrollments = client.organization.academy.enrollments.list(
    order_by="updated_at", order="asc", limit=1000
)

completed = [e for e in enrollments if e.status.type == "completed"]
```

The endpoint serves Claude Enterprise organizations without HIPAA readiness enabled.